**Our team writes everything in Word and Excel. Can I upload those and attach them as documents for Claude to summarize?**

The `document` content block in the Claude Messages API doesn't support formats such as .docx and .xlsx. Convert the file to plain text yourself, then place that text straight into the message. In Python, read the converted file and combine it with your instruction in one `text` block:

```python
import anthropic

client = anthropic.Anthropic()

with open("document.txt") as f:
    text_content = f.read()

response = client.messages.create(
    model="claude-opus-5-6",
    max_tokens=1024,
    messages=[
        {
            "role": "user",
            "content": [
                {
                    "type": "text",
                    "text": f"Here's the document content:\n\n{text_content}\n\nPlease summarize this document.",
                }
            ],
        }
    ],
)
```

No Files API upload or `file_id` is involved here. One exception: a .docx that contains images should be converted to PDF instead.